A meal-kit company's agent builds weekly boxes by checking stock, swapping ingredients and pricing the result. Its developer has two wishes: let the model decide for itself when a step deserves deeper reasoning, and have one dial for how thorough or economical the run is.

The Claude API has a model parameter for each. Adaptive thinking gives Claude control of when and how much to think. Effort adjusts the tradeoff between thoroughness and token efficiency.

```
thinking: {type: "adaptive"}
output_config: {effort: "medium"}
```

With adaptive thinking, Claude determines depth per request and there is no token budget to tune. For effort, `medium` is often a favorable balance, lower values bring fewer tool calls and less preamble, and `max` suits cases where correctness matters more than cost. The developer should confirm that the chosen model supports both parameters.